**Q: My understanding is that closing the Claude sidebar in Word or Excel wipes the chat. Correct?**

No, closing the sidebar doesn't end the conversation. In Claude for Microsoft 365, Anthropic's add-ins for Excel, PowerPoint, Word and Outlook, conversations persist with each file. You can close the sidebar, reopen it the next day and pick up where you left off. For example, a conversation about a Word memo is still there with that memo when you return to it. When you resume, you can continue either by typing on your keyboard or by using your voice.